**Prompt caching on the public tau2-bench harness: cost and pass rate**

Prompt caching is absent from the public tau2-bench harness as shipped, which resends the entire conversation uncached every turn. On September 8, 2026, Anthropic toggled on two cache breakpoints, one on the system prompt and one on the latest message, the setup produced by the Claude API skill's `cost-optimize` command. Claude Sonnet 5 at default effort went from $0.223 to $0.062 USD per retail task, 72% less. Pass rate went from 79.2% to 76.0%. That gap of under 4 tasks falls inside the 85-to-93-of-114 spread of identical cached runs, too small to measure at this sample size.